**Q: Our escalation matrix and playbook are already written up. I take it the regulatory-legal setup lets me hand those over instead of retyping them?**

Correct. The cold-start-interview skill in Anthropic's regulatory-legal plugin, from the claude-for-legal repository, tells Claude to assume that this kind of answer already exists in writing. Its examples are a company description, playbook, escalation matrix, style guide, handbook, jurisdiction list or matter portfolio. For such information, Claude is to prompt for a link or a paste before asking you to type anything from memory.

The default request for anything longer than a sentence is "Paste a link or a doc, or give me the short version." The skill's reasoning is that an interviewer who makes people re-type what they have already written has failed the first job of an interviewer.